While converting survey maps, a cartography agent shows three oddities: a quick file listing hangs behind a long conversion, an exported variable vanishes midway, and a background tile server keeps running after the Stop button.

All three are expected for `bash` in a cloud environment when a Claude Managed Agents session is created with `async_tools={"type": "enabled"}`. All the scripts of a thread (scripts being what the agent starts to make tool calls) share that thread's shell, so a call can wait for the running one to end. The working directory and environment variables can carry over from call to call, even across scripts, but the shell can restart at any time, so don't rely on them.

A process left in the background doesn't keep the session `running` and can outlive an interrupt. It can also stop when the sandbox gets no calls for a few minutes.